**Q: I've been asked to get our brand into Claude Design. We're on the Team plan. What are the steps?**

You'll be creating a design system, which keeps Claude Design projects consistent with your brand, typography, color palette, and component patterns. On Team and Enterprise plans, setup takes four steps:

1. Ask an Owner to turn on Design systems in Organization settings > Artifacts, if it's off.
2. Gather brand assets, such as codebases, slide decks, or other design references.
3. Create the design system from a chat or from Claude Code.
4. Validate that Claude generates designs consistent with your brand.

Once it passes that check, you'll need an Owner or Primary Owner to share it with everyone in the organization or set it as the default.